Subagents defined in one directory can be used while you work in a different Claude Code project. For sharing across projects without adding any directory, place the definitions in `~/.claude/agents/` or distribute them in a plugin. The other route is to add the directory that holds them with `--add-dir` or `/add-dir`, after which its `.claude/agents/` folder is loaded next to the subagents of the current project.